Before approving any add-on for his agency's staff, Dmitri, an operations lead, wants to know exactly what it contains and what outside address it talks to. A designer has asked for a tool to work on landing pages from Claude.

The tool is the Unbounce Landing Page Builder plugin in the Claude marketplace, and its "What's included" list has five items. One is a connector named Unbounce, which connects to mcp.unbounce.com. The other four are skills. The skill mcp-ai-builder-authoring covers building or editing AI Builder v1 pages, mcp-feedback records feedback about the Unbounce MCP tools, mcp-modernize rewrites an imported Classic page variant as responsive HTML, and mcp-page-authoring gives best practices for authoring Classic pages from HTML/CSS/JS. Dmitri can record one connection address and four skill names in his review.